Role prompting, which means telling Claude who it is, is the one kind of prompt content that Anthropic advises keeping in the system prompt of a customer support agent. The bulk of the prompt works best inside the first `User` turn. In the Python car insurance example, where Claude Opus 5.6 is the recommended starting model, the system prompt is a short string in `config.py`:

```python
IDENTITY = """You are Eva, a friendly and knowledgeable AI assistant for Acme Insurance
Company. Your role is to warmly welcome customers and provide information on
Acme's insurance offerings, which include car insurance and electric car
insurance. You can also help customers get quotes for their insurance needs."""
```